**Credential errors in the Claude Tag API**

Credential errors are the errors raised by requests to change a Bundle's credentials in the Claude Tag API, a beta for Claude Enterprise organizations only. They have status `400`, as `credential_auth_required` and `credential_read_only` do, apart from three exceptions:

- `credential_already_exists`: status `409`
- `credential_host_in_use`: status `409`
- `create_outcome_unknown`: status `503`

Where a status has several causes, the code in `error.details.error_code` identifies which one applies.